# How to Order Setup Steps for the Zoom Contact Center Android SDK

Three entries in the Android troubleshooting guide of the Zoom plugin's contact-center skill can be read as steps to follow before a chat or video UI is shown. The Zoom plugin is a partner-built Claude plugin in the anthropics/knowledge-work-plugins GitHub repository, and each step below comes with the failure that the guide links to it.

**Step 1: Initialize the SDK in `Application.onCreate`.** Late initialization is the cause that the guide gives when the SDK works inconsistently across screens. Moving initialization into `Application.onCreate` is the stated fix.

**Step 2: Put the right identifier type in `ZoomCCItem`.** The item accepts two kinds of identifier, and the guide assigns them by use. Chat, video and ZVA take `entryId`. Scheduled callback and campaign take `apiKey`. When the video or chat UI does not open, the guide names the wrong identifier type in `ZoomCCItem` as the cause.

**Step 3: Add listeners before calling `fetchUI`.** A listener is the object that receives the SDK's events. The guide gives two ways in which events stop firing: the listener was attached after service launch, or it was removed early. Its fix is to add listeners before `fetchUI`.

The same steps work backward from a symptom. Behavior that changes from one screen to another points to Step 1. A video or chat UI that never appears points to Step 2, and events that never arrive point to Step 3. Steps 1 and 3 are matters of timing, while Step 2 is a choice between two identifier types.